**`default_config` on `agent_toolset_20260401`**

`default_config` is a field of the `agent_toolset_20260401` entry in a Managed Agents agent's `tools` array. It holds the resolved default configuration for agent tools, typed `BetaManagedAgentsAgentToolsetDefaultConfig`, and has two members: a boolean `enabled` and a `permission_policy` (an always-allow, always-ask or auto policy). The Claude API includes it in the agent object returned by Create Agent, `POST /v1/agents`, which is a beta endpoint requiring `managed-agents-2026-04-01` in the `anthropic-beta` header.